Lucía designs board games and has pasted her full draft rules into a chat with Claude. She suspects two rules contradict each other in rare situations. She has no use for outside articles or anything from her calendar or email, and only wants deeper thought about the text she supplied.

Claude's extended thinking feature, used on its own, is the best choice. It fits when a person doesn't want to search the web or use integrations, the connected sources such as a calendar or email, but just wants Claude to think harder about the query to figure out the answer.

Lucía enables extended thinking without adding web search or research, then asks Claude to find conflicts in the rules. Claude can explore multiple angles before concluding. Research would suit a different goal: synthesizing information from across the web and her integrations into a report.